**Marking a Google project data controls update as a beta call**

Changing the encryption key or storage bucket used for a Google Cloud project through the Claude API is a beta operation, and the request names the beta in an `anthropic-beta` header. The operation is Update Google-Managed Project Data Controls, sent as a POST to `/v1/organizations/providers/google/projects/{project_number}/data_controls` for a project whose ownership the organization has proved. Anthropic's example call supplies this header line, whose value is `google-managed-data-controls-2026-09-01`:

```
anthropic-beta: google-managed-data-controls-2026-09-01
```